Planning who does what on an upcoming project with an AI agent can be practiced in three moves: identify the project and its people, put those team and project details into the bracketed part of a supplied roster prompt, and flag a single job that is not ready to go to an agent yet. That sequence is the "Draft your roster" exercise from the Claude Academy course "Building Effective Human-Agent Teams."